**Editing one metadata key on a memory store**

A developer who wants to delete a single metadata key from a memory store (a named container for agent memories) on the Claude API does not need to resend the other keys, because omitted keys retain their current values. Sending the key with `null` deletes it, while sending it with a string creates it or overwrites the old value.

```json
{"metadata": {"owner": null}}
```

This partial-update behavior belongs to the optional `metadata` parameter of Update a Memory Store, the beta endpoint at `POST /v1/memory_stores/{memory_store_id}`.